A product manager at a veterinary appointment service is planning the spring release. One ticket would let pet owners log in with the Claude account they already have, and she asks whether it can be the clinic portal's only way in.

The feature that fits is Sign in with Claude on Claude Platform, and its status bears on her decision. Signing in with Claude is a Beta Service, which means prerelease software. It is provided under your agreement with Anthropic, such as the Commercial Terms of Service, together with the Service Specific Terms. During the beta, its endpoints, parameters, and behavior can change, and it might not be suitable for production use.

The team should read those terms before committing and weigh the production caveat before relying on it alone. They should also expect that code calling `auth.claude.com` may need updating while the beta lasts.